# Starting values and what to measure yourself on Claude Sonnet 5

Some Claude Sonnet 5 settings come with a recommended starting value, and some also come with advice to test. The table separates the two for three kinds of agent.

| Agent type | Where to start | What to test |
|---|---|---|
| Computer use (the model works from screen images) | 1080p images | Your own trials of the settings, including effort |
| Coding product | `xhigh` or `high` effort | Other effort levels, if you want to tune further |
| Code reviewer | A revised review prompt | Recall or F1 on a subset of evals |

**Computer use.** The capability works across resolutions, with an upper limit of 2576px / 3.75MP. The 1080p figure comes from Anthropic's internal testing, which shows a good balance of performance and cost at that size. Your use case may differ, so conduct your own testing to find the ideal settings. Experimenting with effort, the parameter that trades capability for speed and lower cost, can also help tune how Claude Sonnet 5 behaves.

**Coding products.** Running at `xhigh` or `high` effort is one part of maximizing performance and token efficiency together on Claude Sonnet 5.

**Code review.** A rewritten prompt should be validated before it is trusted. Iterate on it against a subset of your evals or test cases and confirm that recall (the share of real bugs reported) or F1 score (which combines recall with precision) has improved.